**Worked example: watching a pull request with `/loop` in Claude Code**

A pull request (PR) may receive code reviews or fail CI after it is opened. The Claude Code team, writing on June 30, 2026, treats this as a case for a time-based loop, meaning one that a specified time interval triggers. Such loops are best for recurring work and for interfacing with external environments or systems, where a simple approach is to check on an interval and react to what changed.

The `/loop` command re-runs a prompt on an interval. The team's example is:

```
/loop 5m check my PR, address review comments, and fix failing CI
```

**When it stops.** A time-based loop ends when the user cancels it or when the work completes, for instance when the PR merges. For other tasks, completion might be an empty queue.

**Where it runs.** `/loop` runs on the user's computer, so turning the computer off stops it. Creating a routine with `/schedule` moves the loop to the cloud. `/schedule` was in research preview on that date.

**Keeping usage down.** The team names two measures: set longer intervals, or react to events rather than time.

**Checking the fixes.** This loop writes code, and the team holds that "Loops that write code need loops that check it". It recommends a second agent for code review, reasoning that a reviewer with fresh context is less biased and is not influenced by the main agent's reasoning. Either Claude Code's built-in `/code-review` skill or Code Review for GitHub can fill that role.